**I assume `loop.py` in the claude-quickstarts computer-use-best-practices project is also where the tool list and system prompt get built. Right?**

No, those are built in a different file. `computer_use/__main__.py` is the command-line entrypoint, and it contains both `build_tools()` and `build_system_prompt()`.

`computer_use/loop.py` implements the streaming sampling loop, retry, and the wiring for the advisor and for compaction. The advisor is an experimental tool, running entirely on Anthropic's side, that lets the executor model consult a more capable model for strategic guidance. Compaction is the API's server-side summarization of the conversation once input tokens cross a trigger. In short, open `__main__.py` for the entrypoint and the two builder functions, and open `loop.py` for streaming, retries, and the advisor and compaction handling.